**Briefing for sales, marketing and strategy teams: Phoenix by HG Insights**

*Who it is meant for.* The Claude marketplace listing for Phoenix by HG Insights names three audiences: sales teams, marketing teams and strategy teams. It says that Phoenix helps them make data-driven decisions.

*Which decisions it addresses.* Three decision areas appear in the listing. They are target accounts, market sizing and competitive positioning. A team weighing whether Phoenix is relevant can compare its own open questions against those three.

*How it answers questions.* By the listing's account, Phoenix uses agent-based automation to answer complex business questions.

*What data Claude receives.* The listing states that Phoenix gives Claude access to business-to-business (B2B) technographic and firmographic data. Technographic data concerns the technologies that companies use, while firmographic data profiles the companies themselves. With this data available, the listing says, Claude can be used for analysis of technology adoption, for competitive intelligence and for market insights.

*How the tools are divided.* Most Phoenix tools are named for companies: 12 of them start with the prefix `company_`. The plugin also includes two contact tools, `contact_search` and `contact_enrich`, along with a tool called `web_search`. A team reviewing the plugin should note that these three tools sit outside the `company_` group and are part of the same plugin.